An engineer building a subtitle-cleanup tool sends bare requests to Claude Opus 5.6, with no system prompt at all. After seeing the model refer to its own writing speed, she learns that the Claude API inserts a short note about that speed. She looks for a switch to remove it and wonders whether she is paying for text she never wrote.

There is no switch: no request parameter turns the note off, and Claude Opus 5.6 receives it even when a request contains no system prompt. On cost, the note's text isn't billed. On space, it does count toward the context window, and toward any task budget that she sets. When she packs long subtitle files into a request, the note is one more piece of text to allow for.